**Checks that seem to run out of order**

Lena, a game studio tools programmer, wrote two functions for her asset-building agent on the Claude Agent SDK. The first validates a tool call and stores the verdict in a shared variable. The second reads that variable and writes a log line. Sometimes the log line appears before the verdict exists.

Both functions are hooks, callbacks the SDK runs when an agent event fires, and both are registered on `PreToolUse`, the event before a tool call. When an event fires, all matching hooks run in parallel, and they can finish in any order. Listing the validator first does not make the logger wait for it.

The fix is to write each hook so that it acts independently. Lena's logger should work only from the event details it receives and stop depending on the validator's variable. If both return permission decisions, the most restrictive result applies.